Five fields describe every metric in a company data analysis skill generated with Anthropic's data plugin. Definition explains the metric in plain English, and Formula gives the exact calculation. Source points to `[TABLE_NAME].[COLUMN_NAME]`. Time grain is daily, weekly or monthly, while Caveats records edge cases or gotchas. This format is prescribed under Key Metrics in `skill-template.md`, the template belonging to the data-context-extractor skill in the anthropics/knowledge-work-plugins repository.